**What `spend_summary` contains**

`spend_summary` is an object on a request returned by List Spend Limit Increase Requests (`GET /v1/organizations/spend_limit_increase_requests`), a beta organization endpoint of the Claude API. In the example response it contains `actor`, `amount`, `auto_raise`, `currency`, `period`, `period_to_date_spend`, `scope`, `source` and `spend_limit_id`. Both `amount` and `period_to_date_spend` are strings rather than JSON numbers. This excerpt shows only the non-nested fields:

```json
{
  "amount": "50000",
  "currency": "USD",
  "period": "daily",
  "period_to_date_spend": "12050.5",
  "spend_limit_id": "spend_limit_id"
}
```